**Q: Two Bedrock backend classes in the Anthropic Java SDK. Which one?**

Pick by the Amazon Bedrock endpoint you call. Both classes come from one dependency, `com.anthropic:anthropic-java-bedrock`, which you install next to `anthropic-java` at the same version.

- For the `bedrock-mantle` endpoint, use `BedrockMantleBackend.fromEnv()` or `BedrockMantleBackend.builder()`.
- For the `InvokeModel` API on the `bedrock-runtime` endpoint, use `BedrockBackend.fromEnv()` or `BedrockBackend.builder()`.

Each is a `Backend`, a platform-specific implementation that you pass to `.backend()` when building the client. This example targets `bedrock-mantle`:

```java
AnthropicClient client = AnthropicOkHttpClient.builder()
    .backend(BedrockMantleBackend.fromEnv())
    .build();
```

To target `InvokeModel` on `bedrock-runtime`, put `BedrockBackend.fromEnv()` in that position.